A ski resort's Go backend answers guests' questions about lifts and lessons. The infrastructure team's handover note says only that Claude is reached through Amazon Bedrock at the `bedrock-mantle` endpoint, and that replies should appear on screen as they are generated. The developer has to work out which constructor fits.

Amazon Bedrock support in the Anthropic Go SDK sits in one package:

```go
import "github.com/anthropics/anthropic-sdk-go/v2/bedrock"
```

Within it, the endpoint decides the entry point. For `bedrock-mantle`, that is `bedrock.NewMantleClient`, and this client streams over SSE (server-sent events), which matches the resort's wish for incremental replies. The package's other functions, `bedrock.WithLoadDefaultConfig(ctx)` and `bedrock.WithConfig(cfg)`, serve a different endpoint, `bedrock-runtime`, so they are not the choice for this handover note.